A product manager at an online grocer is sketching an admin screen for agent sessions and asks which details a developer could put in its columns.

List Sessions (`GET /v1/sessions`) in the Claude API's Managed Agents beta returns session objects in its `data` array. In the example response, a session has these fields:

- Identity: `id` (such as `sesn_011CZkZAtmR3yMPDzynEDxu7`), `type` (`"session"`) and `title` (`"Order #1234 inquiry"`).
- Setup: `agent`, `environment_id`, `deployment_id`, `resources`, `vault_ids`, `metadata`, `budget` and `async_tools`.
- Progress: `status` (`"idle"`), `outcome_evaluations`, `stats` and `usage`.
- Timestamps: `created_at`, `updated_at` and `archived_at`.

Several fields are nested. `agent` includes the agent's `name`, `version` and `model`, `stats` includes `duration_seconds`, and `usage` includes `input_tokens` and `output_tokens`. In that example `budget` and `archived_at` are null, so the screen should handle empty values.